`supplier-quote-request` in the Claude for Manufacturing plugin, lacking an approved supplier list, draws candidates from ERP vendors only and flags every one as not confirmed approved; lacking standards and clauses, it lists the clauses found on the part record and flags the set as unverified. Without a capability profile, the bid/no-bid in `customer-inquiry-intake` degrades to a constraint-free recommendation and must say so. Without approved normalizations (data fixes the plant has approved), `data-consolidate`, `morning-plant-pulse` and `daily-production-report` propose every fix again and treat every affected figure as provisional.